Model support for progress updates, the beta Claude Platform feature for short notes between tool calls, spans four model families:

- Fable: `claude-fable-5-2`, `claude-fable-5-1`, `claude-fable-5`
- Mythos: `claude-mythos-5-2`, `claude-mythos-5-1`
- Opus: `claude-opus-5-6`, `claude-opus-5-5`
- Sonnet: `claude-sonnet-5-6`, `claude-sonnet-5-5`

With one of these as `model`, a Messages API request shows the notes by setting `thinking.display` to `"updates"` and sending the `thinking-display-updates-2026-08-18` beta.